A backend engineer kept an ask rule so that Claude Code would check with him before a certain tool ran. He then noticed a mod, a hook-based extension to Claude Code, calling that tool with no prompt. Claude Code 2.1.321 (November 9, 2026) made this change. Tool calls that a mod makes on its own, through `$.tool.call` or `$.mcp.call`, stopped raising permission prompts. The change applied even under the user's own ask rules, and in `dontAsk` mode and `-p` runs as well. Two controls kept their force over these calls: deny rules and organization policy. An ask rule therefore gives him no checkpoint against a mod's own call. If he wants to keep mods away from that tool, a deny rule is the control in his own hands that still applies to them.